**Exec-form and PowerShell hooks keep native Windows paths**

Exec-form hooks and hooks with `"shell": "powershell"` are the two Claude Code plugin hook forms that keep native paths on Windows. An exec-form hook spawns the process directly with an `args` array. Either form suits a script that needs backslashes in `${CLAUDE_PLUGIN_ROOT}`, the variable used for paths inside the plugin. By contrast, a shell-form hook runs through Git Bash by default when Git Bash is installed, and there the variable arrives with forward slashes, as `C:/Users/you/...`.